**Can I keep sending `budget_tokens` after upgrading Claude models?**

*My Ruby service has always set a thinking budget. I assumed it's accepted everywhere, but a newer model returned a 400.*

It is no longer accepted everywhere. `budget_tokens`, the fixed token budget for extended thinking, has this status on the Claude API:

- **Removed, with a 400 if sent:** Fable / Mythos 5, 5.1 and 5.2, Opus 4.7 and later, Sonnet 5 and later.
- **Deprecated:** Opus 4.6 and Sonnet 4.6.

Adaptive thinking, which takes no budget, is what to use on Fable / Mythos 5, 5.1 and 5.2, Opus 4.6+ and Sonnet 4.6+. In the Ruby SDK, replace the budgeted setting in `client.messages.create` with:

```ruby
thinking: { type: "adaptive" }
```